**Q: Our SDK spans include prompts, but the traces that the Claude API exports to our backend don't. Shouldn't they match?**

They don't have to match. In OpenTelemetry tracing for the Claude API, each destination has its own content mode, and so does each Anthropic SDK client. The content mode sets whether spans include model prompts and responses. You pick a destination's mode when you add the destination in the Claude Console, and you pick a client's mode when you configure the SDK.

Your client is probably set to Full content (`content`) while the destination is on Metadata only, the default. Another possible cause is a HIPAA or FERPA data-handling restriction with Anthropic, under which destinations export only metadata whatever their mode.